# Questions owners ask about Claude in Chrome on Team and Enterprise plans

Claude in Chrome is the browser extension that lets Claude read, click and navigate websites for users. These answers are for the owners who administer it.

**We're on a Team plan. Do we have to switch the extension on?**

No. Team plans have it enabled by default. The action left to an owner is the opposite one: disabling it in Organization settings > Claude in Chrome if users shouldn't have access.

**I enabled the extension for our Enterprise organization. Will users be told?**

Users receive no automatic notification. If you want them to know it's available, tell them through your internal channels.

**Does enabling Claude in Chrome mean Claude can use it inside Claude Cowork?**

Not by itself, because the two products are managed separately. Turning on Claude in Chrome gives users the use of the extension. A separate capability setting decides whether Claude can use it within Cowork. Either way, the extension must still be installed or deployed in users' browsers.

**Can Cowork browse the web if we never deploy the extension?**

Yes. Cowork has its own browser inside the Claude Desktop app, which works without the extension. It is managed from Organization settings > Capabilities, and Enterprise plans have it on by default.

**Must we pick one browser over the other?**

An organization may run Claude in Chrome, the built-in browser, both of them, or neither.